# Before and after: three replaced behaviors in Claude Code 2.1.309 and 2.1.310

Some changes to Claude Code, Anthropic's agentic coding tool, are easiest to learn as a pair of old and new behavior.

**Managed Agents subagent teams (2.1.309)**

Before: the `/claude-api` skill built Managed Agents subagent teams on `coordinator`.

After: the skill builds them on `multiagent_20261001`, and dynamic workflows are on by default.

**A mod's `Image` inside tmux (2.1.310)**

Before: inside tmux, the `Image` showed only its `alt` text.

After: the image draws, under stated conditions. The tmux options `allow-passthrough` and `focus-events` must be on, and the supported terminals are kitty, Ghostty, and iTerm2 3.5+ with fullscreen rendering.

**The cloud environment dialog (2.1.310)**

Before: the dialog for a cloud session's environment listed every editor at once.

After: network access, setup script and environment variables each open from a row.

Two further 2.1.310 changes for cloud sessions concern the same setup script. A Choose file button was added so that a cloud environment's setup script can be loaded from a file. The checklist displayed at session start was improved to show the script's output in a scrolling box. One release therefore touched three points in the script's handling: where it is opened, how it is loaded, and how its output is read.